The tunnel hostname belongs in an MCP server's own configuration whenever that server builds its public URL from `Host` or from forwarding headers and sits behind a Claude Enterprise MCP tunnel. Neither input carries the public name. `Host` holds the route's internal host and port, such as `docs-mcp.example.corp:8080`. Forwarding headers like `Forwarded` and `X-Forwarded-*` are removed by the tunnel's proxy, which adds none of its own.